Dmitri has the Claude Cookbook's orchestrator-workers example (Python, December 19, 2024) running for his agency: a central orchestrator LLM plans subtasks and worker LLMs write them. Colleagues now complain that it's slow, that a failed draft stays failed, that they merge the drafts by hand, and that the number of drafts feels off.

The recipe suggests four enhancements, and they match those complaints:

1. Run the workers in parallel with `asyncio` for better performance, since the implementation runs them one at a time.
2. Implement retry logic for failed workers.
3. Add a synthesis phase, in which an LLM combines the worker outputs.
4. Experiment with orchestrator strategies, such as asking for more or fewer subtasks.

These are next steps for Dmitri to build himself on top of the example.